**Naming a tool for a hook versus a permission rule**

Pointing a Claude Code hook at a tool calls for the tool's plain name, such as `Edit` or `Bash`, with no parentheses and no specifier. People used to permission rules may expect to write something like `Edit(/src/**)`, but that `ToolName(specifier)` syntax is the permission rule format. The hook field where only bare tool names belong is `matcher`.